**Q: My Python service shares one Anthropic client across many chats. How can I label a single request's trace with the chat it belongs to?**

Set an OpenTelemetry conversation ID for that one call. The Anthropic Python SDK's `open_telemetry` option has a `conversation_id` key, and `with_options()` gives you a copy of the client on which to set it. Build the new dict from `client.open_telemetry`, because the value you pass replaces the whole option, then chain the request onto the copy.

```python
from anthropic import Anthropic

client = Anthropic()
message = client.with_options(
    open_telemetry={**client.open_telemetry, "conversation_id": "conv_42"}
).messages.create(
    model="claude-opus-5-6",
    max_tokens=1024,
    messages=[{"role": "user", "content": "Hello, Claude"}],
)
```

Substitute your chat's own identifier for `"conv_42"`.